# Design note: where Claude Cowork gets its context for a review cycle

A performance review administrator who builds a `/manager-review` skill in Claude Cowork supplies context in three ways: a working folder, connectors and a project.

**The working folder holds the standards.** It is a folder on the administrator's machine, shared with Claude in the Claude desktop app, and it serves as both input and output: Claude reads from it to build the skill and saves the skill file into it. An example layout:

```text
People/perf-cycle
  performance-framework-2026.pdf
  rating-definitions.docx
  review-template.docx
  manager-cycle-instructions.pdf
```

Because the skill is built from the current cycle documents, swapping them for new ones calls for a follow-up: ask Claude to update the skill.

**Connectors supply data from other systems.** A connector links Claude to a tool, and one is added for each tool Claude should use. The administrator controls permissions and access.

- Gusto provides the roster, reporting lines and review-cycle dates, so the packet is built for the right people.
- Asana is optional. Through it Claude reads review-cycle tasks and deadlines, so nothing slips between self-review and calibration.
- Google Drive is the third suggested connector.

**A project supplies continuity.** Someone who runs the cycle each half should create a project from the working folder, which keeps the framework, instructions and memory attached.

The four documents in the folder describe how managers score and write, while Gusto and Asana answer who is being reviewed and what is due when.